**Q: `github_token` on claude-code-action: needed or not? Who does it act as if I skip it?**

It's optional. In the Claude Code GitHub Action, `github_token` sets the token used for GitHub operations. Omit it, and the action authenticates as the Claude GitHub App.

Be careful about which token you supply if you do set it. Passing the default one, as in `github_token: ${{ secrets.GITHUB_TOKEN }}`, keeps CI from running on Claude's commits, because GitHub doesn't trigger workflows on commits made with the default `GITHUB_TOKEN`. To have CI run on those commits, either drop the input or provide a custom app token.